A security lead at a government agency is responsible for more code than her team can read by hand. She wants to find the flaws an attacker could use, learn which matter most, and keep the final say over any fix.

Anthropic describes a use of Claude built for government cybersecurity teams, with the goal of finding exploitable flaws before an attacker does. Claude scans the agency's mission codebases, ranks its findings by how risky they are, and proposes fixes. The ranking tells her team which findings carry the most risk.

Claude's role in this use case ends at the proposal. The agency's security team approves every patch.